**What a complete coordinator run looks like**

Kwame tests software for a startup whose product now includes an agent that starts background workers. He needs a known-good sequence of calls to compare against the logs from his team's build.

The async subagents demo in the Claude Cookbook recipe "Async multi-agent orchestration" (June 2026, Anthropic Python SDK with `asyncio`) gives him one. It has no domain logic, so only the lifecycle shows. In the sample run with Claude Opus 4.8 (`claude-opus-4-8`), the lead, which is the coordinating agent, followed the spawn, status, collect, kill path:

1. One `create_subagents` call returned `spawned: helper1, helper2, helper3`.
2. One `get_status` call checked on the helpers.
3. Three `wait_for_message` calls collected their reports.
4. One `kill_subagents` call dismissed them.

The recipe's tool-call summary recorded the same six calls:

```
lead: 3×wait_for_message, 1×create_subagents, 1×get_status, 1×kill_subagents
```